**Missing read-only totals in a profile update**

An update record for a Claude Code agent proxy profile (a bundle of access policy) does not always state how many GitHub repositories are readable but not writable afterward. Absence has two possible causes: no read-only repositories existed before or after the change, or the number is unknown. The total is `read_only_repo_count`. Without it, the entry also lacks the flag showing that `read_only_repo_ids_added` or `read_only_repo_ids_removed` hit its cap, namely `read_only_repo_ids_truncated`. Both fields are in `github_access_changes` on `ccr_agent_proxy_profile_updated`, served by the Claude Compliance API at `GET /v1/compliance/activities`.